EFS, short for Enterprise Frontier Safeguards, is not a HIPAA-eligible service. Your Business Associate Agreement (BAA) with Anthropic, the agreement that supports processing protected health information (PHI) on the Claude API, does not cover it. The rule that follows is direct: do not send PHI to a workspace that uses EFS. EFS ZDR, the zero data retention arrangement under this name, is in beta and is a separate arrangement from HIPAA readiness.